**Q: Is there something I can add to Claude for Ticket Tailor, or am I thinking of a different ticketing service?**

You have the right one. Ticket Tailor is listed as a plugin in the Claude marketplace, at claude.com/marketplace/plugins/ticket-tailor. The listing describes it as an "Event platform for managing tickets, orders & more" and carries an "Add to Claude" link, which opens in a new tab. The plugin is meant for event organisers, and it provides tools for interacting with a Ticket Tailor box office account. Its listed tools include ones for events, discounts, bundles, check-ins and checkout forms.